**Can `user_location.type` be "exact" if I know precisely where the user is?**

*Claude web search, Messages API. I have good location data and want the results to reflect it.*

No, `type` must be `approximate`. The `user_location` object localizes search results, and it needs at least one of these four fields:

- `city`: the city name
- `region`: the region or state
- `country`: a two-letter ISO 3166-1 alpha-2 code, such as `US`
- `timezone`: an IANA time zone ID, such as `America/Los_Angeles`

An unsupported country code is rejected with a 400 error. Here is the tool with all four fields filled in:

```json
{
  "type": "web_search_20250305",
  "name": "web_search",
  "user_location": {
    "type": "approximate",
    "city": "San Francisco",
    "region": "California",
    "country": "US",
    "timezone": "America/Los_Angeles"
  }
}
```